If your Google Cloud policy can admit only entire organizations, your Anthropic account team supplies the ID that you need to allow. With the exception in place, the project that you're linking in the Verification Portal for Claude Platform can give a role to Anthropic's verifier service account, though the edit may need up to 15 minutes before it applies. Run the command again after the change. The policy involved is domain-restricted sharing, which restricts IAM grants to members of your organization.